# Exercises: which turns pass the late-result ordering check?

In each case below, Claude called a custom tool that transcodes a video, and the application used async tools in the Claude Messages API. It answered the call with a `tool_result` that had `status: "running"`, and Claude replied with text. The outline shows what the application appends next. The `tool_result` in it is a *late result*, meaning a further result for a call that was already answered as running. Decide whether the order triggers `` `tool_result` blocks must come before other content ``.

```text
A. user [ tool_result (status "completed"), text "Is it done?" ]

B. user [ image (a thumbnail), tool_result (status "completed") ]

C. user [ text "Use a smaller file size" ]
   user [ tool_result (status "running") ]

D. user [ tool_result (status "completed"), image, text ]
```

## Answers

**A passes.** Text is welcome beside a late result when it follows the result.

**B fails.** An image counts as other content just as text does, and here it precedes the late result inside one message. Swapping the two blocks so that the `tool_result` leads fixes the request.

**C fails.** The late result opens its own message, but the Messages API joins consecutive `user` messages, so the check sees one turn that starts with the text. A progress update with `status: "running"` is a late result too.

**D passes.** Several non-result blocks may be present, provided that all of them come after the `tool_result` blocks.

B and C together show the full meaning of the error: other content came ahead of a late result, whether in the message that holds the result or in the `user` message just above it.